A personal skill that works in a local Claude Code session in Claude Desktop can be missing once you work over SSH. The reason is that an SSH session looks for personal skills in the home directory of the remote host, not on the computer running the app. Local and SSH sessions use the same path, `~/.claude/skills/`, but each one reads it on a different machine.